# Worked Example: Four Government Requests to Anthropic

The hypothetical cases below apply Anthropic's policy on government requests for information about customers and end users of its services. Under that policy, Anthropic discloses such information only in accordance with valid legal process, apart from an exception for certain emergencies.

**Case 1: a request with no legal process and no emergency.** An agency asks for information about a user and supplies nothing further. Anthropic does not disclose the information, since neither valid legal process nor the emergency exception is present.

**Case 2: a validly issued warrant.** A warrant that was validly issued is one of Anthropic's examples of valid legal process, and a validly issued subpoena is another. This request meets the condition under which disclosure can occur.

**Case 3: a sweeping, unclear request.** The requester asks for a very wide set of information in imprecise terms. Anthropic may reject a government request that is overly broad, and it may reject one that is vague.

**Case 4: a claimed emergency without legal process.** The outcome turns on what Anthropic believes. Suppose it believes that the situation may result in imminent physical harm or death, and also that handing over the information without delay may avert the emergency. Then it will make an exception to the legal-process requirement. Suppose instead it believes the danger is real but does not believe that prompt disclosure may avert it. Only one of the two conditions is met, so the exception does not apply and valid legal process is still required.